An integration test for a tenant-messaging app disconnects a property manager from Claude billing, then checks that the old credential is dead. It passes for recent customers and behaves oddly for the earliest ones.

Those early customers approved the deprecated `org:billing_attribution` scope, since replaced by `billing:attribution`. Claude Platform OAuth (beta) treats their access tokens differently in two ways. First, sending such an access token as `token` to `https://auth.claude.com/v1/oauth/revoke` ends only that token and leaves the connection in place. Ending the connection takes `connection_id` (an `ocon_` ID) or `user_profile_id` (a `uprof_` ID, which ends all of the app's connections on that profile). Second, after the connection does end, its access token might keep working until it expires.

The test should revoke by ID and look for the connection in the response's `revoked_connection_ids` list, without requiring the old access token to fail immediately.